Hoping to keep things minimal, the developer of a wedding-seating planner gave her agent a one-line tools entry so it could edit guest lists. She assumed that meant file access only.

In Claude Managed Agents, the short form `{type: agent_toolset_20260401}` enables the entire prebuilt toolset, all eight tools: `bash`, `read`, `write`, `edit`, `glob`, `grep`, `web_fetch` and `web_search`. Her agent could therefore search and read the web. The recommended starting point names both web tools and switches them off, instead of leaving the result to the API default:

```yaml
type: agent_toolset_20260401
configs:
  - {name: web_fetch, enabled: false}
  - {name: web_search, enabled: false}
```

The other six tools stay available for working on the seating files.